Halfway through connecting a florist's ordering site to the Claude API, a freelancer stalled: she could edit the GitHub Actions files but had no rights to create anything in the client's Anthropic organization. For the next client, she wants a list to send ahead.

The setup is Workload Identity Federation (WIF), which exchanges a GitHub identity token for a short-lived Anthropic access token. It touches both platforms, so her list covers both:

- **Anthropic organization ID**, found on the Organization page of the Claude Console at `platform.claude.com/settings/organization`.
- **Console permission** to create service accounts, federation issuers and federation rules for that organization.
- **A GitHub repository** where she can edit workflow files and grant the `id-token: write` permission.

Familiarity with the three WIF concepts (service accounts, federation issuers and federation rules) is also a prerequisite. On the florist job, the second item was the missing one.